Priya, a recruiter, ends each task she hands to Claude Cowork with a line like "check with me before you touch my connected apps." She would rather set that preference with a control than type it every time.

The control she wants is Cowork's approval mode. It determines when Claude asks her before taking an action, and using a connector (a service linked to Claude) is one such action. Her account shows **Chat** and **Cowork** as separate options in the message box, so she selects a mode from the picker below that box. To compare the modes before committing, she hovers over each one and the menu's description appears. On Team and Enterprise plans an admin decides which modes members get, and the picker doesn't appear when neither Automatically approve nor Skip all approvals is available.